**Solving the same problem for the third time**

Arjun, a technical support engineer, has just walked a third customer this month through setting up webhook notifications. He would like the fourth customer to find the instructions without opening a ticket.

Anthropic's Customer Support plugin offers `/kb-article`, which drafts a knowledge base (KB) article from a resolved issue. The aim is to reduce future ticket volume. Arjun's request looks like the README's illustrative example:

```
/kb-article How to configure webhook notifications —
     just resolved this for the third customer this month
```

The example has Claude generate a structured how-to article with four parts: prerequisites, step-by-step instructions, verification steps and common issues. The article is optimized for search. Because the command starts from an issue that has already been resolved, Arjun runs it after the fix is known.